The `cold-start-interview` skill of the ip-legal plugin (anthropics/claude-for-legal) builds a fresh professional profile from two inputs only: the user's typed answers and the documents they explicitly share. It tells Claude not to read the user's personal Claude history, unrelated conversations or home-directory CLAUDE.md, and not to fill gaps from ambient context, prior sessions or user memory. If something relevant turns up in the current conversation, Claude asks before using it. Nothing personal goes into the practice profile unless the user types it or approves it.